**Q: I've connected the Agility CMS plugin to Claude. What happens first?**

The plugin includes a skill named `get-started` for that moment. It confirms which account is connected and helps you pick an Agility CMS instance to work in.

Three situations call for it: the user is new to Agility CMS in the current chat, the user asks to get started or set up, or the Agility CMS plugin has just been connected. Your case is the third one. The plugin's five other skills are `brand-voice`, `build-frontend`, `build-pages`, `content-modeling` and `edit-content`, which cover copy, front ends, page structure, instance structure and content items.